**Q: Allowed `status` values on a claude-for-manufacturing variant row? And when is an explanation mandatory?**

Each row of the variant manifest, the handoff from `design-space-explore` to `trade-study-report` in Anthropic's claude-for-manufacturing plugin, has a required `status` enum with five values: `generated`, `regeneration_failed`, `skipped`, `hand_authored` and `reused_existing`. The last of these exists from contract version 4.

The companion field `status_detail` is a string or null. It is required whenever the status is anything other than `generated`, and its purpose is to say why the variant failed or was skipped. A successfully generated row can leave it null, as the contract's worked example does:

```yaml
status: generated
status_detail: null
```